API version `2026-10-21` is what the newest major versions of the Anthropic SDKs send, including when they are used with Claude Models on Google Cloud (Anthropic managed). That version rejects some requests that older code sends, so existing calls may need changes after moving to a new major release. The recommendation for this platform, the Anthropic-operated Claude API reached through a Google Cloud project, is still to use the latest release of each SDK. Its clients are in beta.